**Honestly, I don't like what the dream did with my agent's memory. It merged notes I wanted kept apart. How do I undo it in Claude Managed Agents?**

There is nothing to roll back, because your original store was never changed. A dream, which is in research preview, reads an input memory store and past sessions, and it never deletes or modifies those inputs. Its result lands in a separate store.

Once the dream is `completed`, that output is an ordinary memory store in your workspace. Review it with the Memory Stores API or in the Claude Console. If the review confirms that you don't want it, discard it in either of two ways: delete that memory store or archive it. Your input store still holds the notes exactly as the dream found them.